Every night a game studio launches a series of agent runs that review its engine code, each against the same GitHub project. The developer worries about startup time and is sketching a scheme to zip the code and ship the archive in himself.

Claude Managed Agents (beta) already addresses repeat use. When a repository is mounted as a `github_repository` session resource, meaning an entry in the `resources` array that clones the repo into the session container, the platform caches it. Future sessions that use the same repository start faster.

He only needs to keep mounting the same repository in each new session. In TypeScript:

```ts
await client.beta.sessions.create({
  agent: agent.id,
  environment_id: envId,
  resources: [{
    type: 'github_repository',
    url: 'https://github.com/owner/engine',
    authorization_token: process.env.GITHUB_TOKEN,
  }],
});
```

The mounted copy also comes with `git` access through `bash`, so the agent can commit and push.